PyPDF and similar packages can extract the text from a slide deck, but that text is often a poor input for a model. Decks lean heavily on charts and graphs, so a model given only extracted text struggles to reach the information it actually needs. The Claude Cookbook recipe "Working with charts, graphs, and slide decks" (March 3, 2024), which uses `claude-sonnet-5-5` in its code, points to Claude's PDF support as a good replacement, because that feature processes a PDF with vision as well as extracted text.